**Spend per user, Claude platform organization Analytics API. Which path?**

Use Get Per-User Cost in the beta organization Analytics API on the Claude platform:

```
GET /v1/organizations/analytics/user_cost_report
```

For a date range, it returns per-user cost in USD. Anthropic's API reference tags the endpoint Legacy and describes it as "[Legacy] Get per-user cost in USD across a date range." Its token counterpart is Get Per-User Token Usage at `GET /v1/organizations/analytics/user_usage_report`, likewise Legacy, which reports how many tokens each user consumed over the range and not what they cost.